**Q: I believe `CLAUDE_CODE_FORK_SUBAGENT=1` works with `claude -p` these days. Can you confirm? Anything else in that release for SDK or Vertex AI users?**

Confirmed. Claude Code 2.1.121 made `CLAUDE_CODE_FORK_SUBAGENT=1` work in non-interactive sessions, which covers both the SDK and `claude -p`. Two other changes in 2.1.121 fit your question. On Vertex AI, Claude Code gained support for X.509 certificate-based Workload Identity Federation, described in the changelog as mTLS ADC. In the SDK, `mcp_authenticate` gained support for `redirectUri`, which serves custom scheme completion and claude.ai connectors.